**The benefit claimed for Breezy HR MCP**

*Question:* My manager wants one sentence on why our recruiters would use Breezy through Claude. What benefit does the Breezy HR MCP plugin actually claim for itself?

*Answer:* The claim on its Claude marketplace listing reads: "This conversational approach streamlines and simplifies recruiting functions across your hiring team." The conversational approach means completing recruiting tasks in natural language with Claude, which the Breezy MCP server connects directly to your Breezy Hire instance. Those tasks range from viewing candidate and position data to emailing candidates and analyzing hiring pipelines and workflows. When you pass the sentence on to your manager, attribute it to the listing, since it is the listing's own description of the plugin, and note that it is framed around the hiring team.